One data retention rule survives a move between Amazon Bedrock and Claude Platform on AWS in either direction. The platforms differ in who acts as data processor, AWS on Bedrock and Anthropic on Claude Platform on AWS, yet certain models carry a retention requirement on both. Staying on Bedrock does not avoid it, and migrating does not lift it. The models concerned are called Covered Models, and Claude Opus 5.6 is one of them.